Developers who want Claude to run code without executing it in their own application can leave that work to the Claude API. Commands run on the server, and their results reach Claude in the same request, with no `tool_result` block, the usual carrier of tool output, needed from the developer for them. This is how the code execution tool works. The result is delayed to a later response when Claude calls one of the developer's client tools alongside it.